**Q: Code review disagreement. My teammate moved our product details and sample dialogues out of the system prompt and into the first user message of our Claude Opus 5.6 support agent. I think that muddles instructions with the customer's conversation. Who's right?**

Your teammate is. Keeping everything in the system prompt looks tidy because it separates instructions from the conversation, and the temptation is common. Anthropic's guidance for support agents, however, is that Claude works best when the bulk of the prompt content is written inside the first `User` turn, so product details and sample dialogues belong there.

There is one exception: role prompting, the text that tells Claude who it is, such as "You are Eva, a friendly and knowledgeable AI assistant for Acme Insurance Company." That stays in the system prompt.